Messages API calls made through an SDK stay as they are when you migrate from Claude Models on Google Cloud (Google managed) to Claude Models on Google Cloud (Anthropic managed). The exceptions are model IDs and features, which you check separately, and you also replace the import and the client. A cURL request is different: its URL, its headers, and its body all need changing.